Counting affected thinking blocks in a Claude Messages API response means counting array entries: zero entries says no block was dropped and none failed the preserved-thinking check, and otherwise each troubled block gets its own. To locate one, apply its `path`, such as `messages.7.content.0`, to the `messages` array exactly as you sent it. Entries are typed `thinking_dropped` or `thinking_mismatch_allowed`. The array is `input_transformations`, available under the beta header `thinking-binding-controls-2026-08-01`. In Python, with the request body held as a dict:

```python
_, m, _, c = "messages.7.content.0".split(".")
block = request_body["messages"][int(m)]["content"][int(c)]
```